**Q: I'm the Owner of our Claude organization, but someone else administers Slack. Can she generate the Claude Tag pairing code today so I can enter it tomorrow?**

That won't work, because a pairing code expires 15 minutes after it's issued, and it works only once. The code is what Claude returns when a Slack workspace admin sends `@Claude connect`, and you redeem it on the Claude Tag setup page. Agree on a time when you're both online, have her send you the code, and redeem it right away.

The part to start early is the install request. Ask her to install the Claude app from claude.com/claude-for-slack well ahead of time, since app approval can take a while. Claude Tag requires a Team or Enterprise plan.